**Once protected, protected until the grant is forgotten**

A relocated credential store that the Windows profile grant has protected once stays protected, even if its variable later changes or is removed, and even under `--replace-excludes`; only forgetting the grant ends it. Timing matters the other way too: setting such a variable after granting has no effect until `srt-win profile grant` runs again, reading its own environment, and meanwhile a moved cargo home is withheld as `CARGO_HOME`, with the reason shown under `env_withheld`. The Anthropic Sandbox Runtime (srt, Windows alpha) lists these recorded locations as `env_exclusions` in `srt-win profile status`.